**Q: Which headers go on a request to the Claude API's effective spend limits endpoint, and how do I pass my key?**

Anthropic's example request for `GET /v1/organizations/spend_limits/effective` (List Effective Spend Limits) sends two headers. The key travels as a bearer token in `Authorization: Bearer $ANTHROPIC_API_KEY`, and `anthropic-version` is set to `2026-10-21`:

```bash
curl https://api.anthropic.com/v1/organizations/spend_limits/effective \
    -H 'anthropic-version: 2026-10-21' \
    -H "Authorization: Bearer $ANTHROPIC_API_KEY"
```

Here `$ANTHROPIC_API_KEY` is a shell variable that holds your key. The `anthropic-version` header is an optional string for this endpoint, although the example includes it. Only Claude Enterprise organizations are supported; Claude Console organizations are not.